# Claude Models in Time: Cutoffs, Snapshots and Retirement

Several dates describe a Claude model, and each answers a different question.

The *reliable knowledge cutoff* marks the point through which a model's knowledge is most extensive and reliable. The *training data cutoff* describes the wider range of data used in training. For the latest models the two coincide: Oct 2026 for Claude Opus 5.6 and Claude Sonnet 5.6, and Jun 2026 for Claude Fable 5.2 and Claude Haiku 5.5.

A model ID names a pinned snapshot. This holds for every Claude ID, including those without a date, such as `claude-opus-5-6`, the style in use from the 4.6 generation on. Models before that generation also have a Claude API alias, a convenience pointer that resolves to the dated ID. For a dateless model, the alias simply repeats the ID.

The *retirement* date is Anthropic's commitment for the platforms it operates, expressed as an earliest date. Claude Haiku 5.5 retires not sooner than October 7, 2027, and Claude Fable 5.2 not sooner than November 9, 2027. Claude Opus 5.6 and Claude Sonnet 5.6 share December 21, 2027.

Which schedule governs an application depends on where it runs. Claude Platform on AWS follows Anthropic's first-party model lifecycle and uses Claude API model IDs (in dateless form where the Claude API has an alias) instead of Bedrock-style ones. Microsoft Foundry follows the Claude API lifecycle schedule. A Foundry request sends the deployment name, which defaults to the Claude API model ID, or to the alias where one exists. Partner-operated platforms decide their own dates, as Amazon Bedrock and Claude Models on Google Cloud (Google managed) do.